Run `/claude-api preserved-thinking-migration` from the repository that builds your Claude API requests. This subcommand of the `claude-api` skill in Claude Code finds and fixes code that edits request history in ways that invalidate `thinking` blocks. Under preserved thinking, a block stays valid only while the `system` prompt, the `tools`, and the messages before it remain unchanged. The work involves real Messages API test requests billed at the model's normal rates, so the skill tells you the cost and waits for your approval.